**Meridian demo eval: cost results from August 2026**

Claude Academy's demo eval, recorded in August 2026, ran 50 project reports of the fictional consultancy Meridian through three models.

| Model | Completed | Run cost | Cost per completed task |
|---|---|---|---|
| Claude Haiku 4.5 | 42 of 50 | $0.0380 | $0.0009 |
| Claude Sonnet 5 | 50 of 50 | $0.0984 | $0.0020 |
| Claude Opus 5 | 50 of 50 | $0.2323 | $0.0046 |

Run cost is the total for all calls in a run, and the last column divides it by the tasks completed. Results will differ on newer models.